A $25 limit is written as the string "2500" on a Managed Agents deployment, because the amount is counted in cents. The sample output of `GET /v1/deployments`, in the Claude API's Managed Agents beta, shows this value with the currency `USD` inside `max_list_cost`, alongside `"type": "limit"`. The deployment field that contains the whole object is `budget`.

```json
{"type": "limit", "max_list_cost": {"amount": "2500", "currency": "USD"}}
```